Gateway, Amazon Bedrock, and Workforce Identity sign-ins for GCC High and DoD tenants run in the system browser in Claude Desktop on 3P, as the OS broker isn't supported for them. The browser meets a compliant-device or managed-device Conditional Access policy only if it's integrated with device identity. Setup has three parts: register `http://127.0.0.1/callback` as a redirect URI, use `https://login.microsoftonline.us/TENANT_ID/v2.0` as the `issuer`, and set the flow key to `browser` or leave it unset.

| Feature | Object with `issuer` | Flow key |
| - | - | - |
| Gateway | `inferenceGatewayOidc` | `inferenceGatewayOidcAuthFlow` |
| Amazon Bedrock | `inferenceIdpOidc` | `inferenceIdpAuthFlow` |
| Workforce Identity | `inferenceVertexWorkforceOidc` | `inferenceVertexWorkforceAuthFlow` |